**Briefing: Fiona Fung's Code with Claude session on running an AI-native engineering org**

*Speaker.* Fiona Fung, Leader for Engineering and Product for Claude Code and Cowork.

*Format.* A Code with Claude session with a recording available to watch. Its page on claude.com is https://claude.com/code-with-claude/session/ldn-running-an-ai-native-engineering-org.

*Premise.* The session description opens with this claim: "When agentic coding goes from individual tool to org-wide default, the tool isn't the hard part…your processes are." The claim carries a condition. It applies at the point where agentic coding stops being something individual engineers use and becomes the default across a whole organization. At that point, the description argues, the difficulty lies in the organization's processes and not in the tool.

*Content.* Fung uses Anthropic as her case, and the session covers two subjects:

1. How the bottlenecks changed at Anthropic. The description names three areas: review, ownership and hiring.
2. The norms that Anthropic rewrote in order to keep shipping.

*How the parts fit.* The premise is a general statement addressed to the audience's own organizations, which is why it speaks of "your processes." The content is specific to one company, and the description writes about the norms in the first person, as "the norms we rewrote to keep shipping."